ZDR, short for zero data retention, is a status for which Claude Platform's token counting feature is eligible. Token counting is the stable feature, exposed on the Claude API as `messages/count_tokens`, that determines the number of tokens in a message before it goes to Claude. The eligibility comes with one qualification: restrictions apply to Covered Models.